Rate limit and overload errors still reach your code when a Claude API request sets `fallbacks`, so ordinary retry handling for them remains necessary. Neither kind of error moves the request to a different model. That move happens only when a safety classifier refuses the request, which is the one event that the server-side fallback beta acts on.